Claude's built-in browser is the browser included in Claude Desktop, the Claude desktop app. It works in Claude Desktop on macOS, Windows, and Linux (beta). The built-in browser is also available on web and mobile, but only when the desktop app is online. Organizations on Team and Enterprise plans have browser controls that turn it on or off.